"The lenient setting should never throw," reads a bug report for a radio-drama scriptwriting tool on `claude-opus-5-5`. The tool passes a refused, half-finished monologue to another model to complete, and sometimes crashes on a 400.

The setting is `best_effort`, a redemption mode of the fallback credit beta on Claude Platform (`fallback-credit-2026-07-01`). It serves many failed redemptions at the normal price, but a continued response, one that sends back the refused `content`, can still fail:

- If its `fallback_credit_token` fails, `best_effort` returns a 400 error on models that reject prefill. `strict` returns a 400 for it as well.
- If the request can't be continued at all, both modes return a 400.

The tool therefore needs its 400 handler in either mode. It needs no branch for the `reason` `continuation_excluded`, which is never returned, since that second case is always an error.